**Q: zoom-meeting-sdk-android is flagged as not user-invocable, right? What triggers does it list?**

Right. In the partner-built Zoom plugin of anthropics/knowledge-work-plugins, the frontmatter (the header block at the top of SKILL.md) of `zoom-meeting-sdk-android` sets `user-invocable` to false and lists six trigger phrases:

```yaml
user-invocable: false
triggers:
  - "meeting sdk android"
  - "zoom android sdk"
  - "android default ui"
  - "android custom ui"
  - "join meeting android"
  - "start meeting android"
```

Two of the phrases name the SDK, two name the UI modes (default and custom), and two name the meeting actions of joining and starting. Every one of the six contains the word "android".